**What should an outdated copy of my MCP App widget look like to the user? I don't want people poking at the wrong cart.**

Handle it in the widget's render function: disable the buttons and show a banner that points the user to the newest instance. Claude has no host API that unmounts earlier instances when a newer one appears, so the older copy has to present itself as inactive. The state comes from `superseded`, the flag that the supersession election sets when a younger sibling exists. A TypeScript example for a cart:

```ts
function render() {
  card.classList.toggle("superseded", superseded);
  badge.textContent = superseded ? "Superseded" : "Live";
  addButton.disabled = superseded;
}
```

`card`, `badge` and `addButton` are elements in your widget's DOM. Call `render()` each time `superseded` is recomputed.